A crossword app has clue generators in four languages, and its developer keeps a cheat sheet that says only "set the region on the client". She copies the Python spelling into a TypeScript file, and a colleague points out that it is the wrong name there.

The SDK clients for Claude in Amazon Bedrock (the Messages API on the `bedrock-mantle` endpoint) each spell the AWS region option their own way:

```python
client = AnthropicBedrockMantle(aws_region="us-east-1")
```

```typescript
const client = new AnthropicBedrockMantle({ awsRegion: "us-east-1" });
```

```csharp
var client = new AnthropicBedrockMantleClient(new() { AwsRegion = "us-east-1" });
```

```go
bedrock.MantleClientConfig{AWSRegion: "us-east-1"}
```

Python takes `aws_region`, TypeScript takes `awsRegion`, and C# takes `AwsRegion`. In Go, `AWSRegion` is a field of the `bedrock.MantleClientConfig` struct. If she would rather keep the region out of these four files, she can set the `AWS_REGION` environment variable instead of passing the option.